Kapture Browser Automation, the Claude marketplace plugin that lets AI assistants like Claude control web browsers through a Chrome DevTools extension, is not limited to a single browser connection. Among the key features on its listing is "Support for multiple simultaneous browser connections", meaning that several connections can be active at the same time.